**Q: I run a production service on the Claude API with both my Team plan's included credits and a prepaid balance. What happens the moment the included portion hits zero?**

Your requests keep going. When the monthly API credits from a Claude Max, Ultra, or Team plan are used up and the linked Claude Console organization also holds purchased credits, usage carries on against the purchased balance. Included credits are always spent first, and purchased ones after.

If auto-reload is turned on, it tops up the purchased balance. It looks only at that balance and triggers when it reaches your threshold, which can happen even while included credits remain.